The financial analysis core plugin, part of Anthropic's financial services plugins for Claude, includes MCP (Model Context Protocol) connectors for third-party financial data providers. These include Daloopa, Morningstar, S&P Global, FactSet, Moody's, MT Newswires, Aiera, LSEG, PitchBook, Chronograph, and Egnyte. Access to a connector may require a separate subscription or API key from that provider, so contact your data provider for details.